**Q: What does an MCP governance amendment proposal have to contain, and how fast can it go to a vote?**

A proposal to amend the governance structure of the Model Context Protocol (MCP) has to meet four requirements:

1. It is submitted in writing, with a clear rationale for the change.
2. It includes the specific language that modifies the existing governance provisions.
3. It allows a comment period of at least five days before the vote.
4. It is decided by a recorded vote of the Core Maintainers, the group that steers MCP's overall direction.

On timing, the five-day comment period is the minimum wait before voting. Only Lead Maintainers can submit such a proposal, two-thirds of all Core Maintainers must approve it, and LF Projects, LLC must also approve it.